A gateway administrator supplies request headers to Claude Code through the `customHeadersHelper` setting. One header carries a token that his gateway expires after two minutes, and developers complain of rejected requests a few minutes into each session.

By default, Claude Code refreshes the headers from `customHeadersHelper` every `300000` milliseconds, which is five minutes, longer than his token lives. The environment variable `CLAUDE_CODE_CUSTOM_HEADERS_HELPER_TTL_MS` changes that interval, also in milliseconds. A one-minute refresh can go in a settings file:

```json
{
  "env": {
    "CLAUDE_CODE_CUSTOM_HEADERS_HELPER_TTL_MS": "60000"
  }
}
```

The variable requires Claude Code v2.1.341 or later, so he should confirm the developers' versions before relying on it.